**Capping how many tunnel certificates come back**

No more than 20 certificates are returned by default from `GET /v1/organizations/tunnels/{tunnel_id}/certificates`, the Admin API beta endpoint called List Tunnel Certificates. It is deprecated in favor of `/v1/tunnels` on the Claude API. A caller who wants a different ceiling for an MCP tunnel's certificate list can choose any value from 1 up to 1000. That number is passed in an optional query parameter, `limit`.

```
?limit=1000
```